**Q: I've hit `Esc` and `Ctrl+C` several times, and my `/loop 5m` in Claude Code keeps firing. Is it broken?**

Nothing is broken. `/loop 5m` is a fixed-interval loop, and neither `Esc` nor `Ctrl+C` stops that kind. The same holds for any task you scheduled by asking Claude directly. Those keys are for self-paced loops, where you left out the interval and Claude chooses each delay. To end yours, ask Claude to cancel it in plain language:

```text
cancel the deploy check loop
```

If you never cancel it, the loop doesn't run forever, because it ends 30 days after you start it.